**How should I check enum values from Claude Fable 5.2 structured outputs?**

*My Python code uses `==` on a category field and misses now and then. What's the safe pattern?*

Ignore case when you compare. With structured outputs on Claude Fable 5.2, on any other model numbered 5.5 or lower, and on Claude Mythos Preview, the capitalization of a string `enum` value may not match your schema. Map the result back to your own spelling:

```python
allowed = ["Conversation Topic 1", "Conversation Topic 2", "Conversation topic 3"]
canonical = {v.lower(): v for v in allowed}
value = canonical["Conversation Topic 3".lower()]  # "Conversation topic 3"
```

Also design the enum so that no two values differ only in capitalization. If two did, a case-insensitive comparison couldn't tell them apart.